Admin tooling for provisioning the Claude Microsoft 365 add-in is stored in `claude-for-msft-365-install/`. Plugins written by the partners LSEG and S&P Global are in `plugins/partner-built/`. Per-vertical skill and command bundles, along with MCP (Model Context Protocol) connectors, live in `plugins/vertical-plugins/`, while each named agent's self-contained plugin is under `plugins/agent-plugins/`. Five scripts (`deploy-managed-agent.sh`, `check.py`, `validate.py`, `orchestrate.py`, `sync-agent-skills.py`) sit in `scripts/`. This is the layout of Anthropic's Claude for Financial Services repository, `anthropics/financial-services`.